# Walk-through: a rotated token that Terraform never sent

An engineer manages an `anthropic_beta_vault_credential` with the Anthropic Terraform provider, which is in beta. The credential holds the token for an MCP server that a Managed Agents agent uses. After rotating the token, she supplies the new value and applies, yet the new token isn't sent. Here is how she works through it.

**First, the variable.** The secret goes into `token_wo`, a write-only argument: Terraform forwards it to the API but keeps it out of state and plans. The credential's other secret arguments, such as `secret_value_wo`, behave the same way. The variable that supplies one should be ephemeral, and hers is:

```hcl
variable "tracker_token" {
  type      = string
  ephemeral = true
}
```

**Second, the version argument.** This is the cause. Terraform cannot notice that a write-only value has changed, and it can't read the old one back because the API never returns secrets. The signal has to come from the companion `_wo_version` argument that each write-only argument has. She changes `token_wo_version` and applies again, which sends the new token.

**Third, the URL.** While in the file, she compares the credential's `mcp_server_url` with the agent's `mcp_servers` entry. The URL is the only thing the API uses to pair a vault credential with an agent's MCP server, so the two must be the same URL.

**If the apply had returned an API error.** The provider reports four details: the error's message, its type, the endpoint, and the request ID. To report a problem, she would open an issue at https://github.com/anthropics/terraform-provider-anthropic/issues and include that request ID.